Right after a gym chain links its Claude organization, a fitness-coaching app fires off a welcome message billed to the chain. That first call sometimes fails with `user_profile_billing_not_authorized`, yet the same call succeeds when a developer tries it a minute later.

In Linked billing (Claude Platform OAuth, beta), a connection is the link between a customer's Claude organization and one of your user profiles. A new one can need about 10 seconds after the code exchange before it works. If a request is refused with `user_profile_billing_not_authorized` inside those 10 seconds, wait until they have passed and resend it. On `/v1/messages`, read the code from `error.details.error_code`.

Recording the time of the exchange lets the app tell this case apart. A refusal that persists after the 10 seconds needs troubleshooting.